**Q: What comes bundled with Google Ads by Markifact?**

One connector and three skills. The connector is named Markifact and connects to api.markifact.com. The skills are `getting-started`, `google-ads` and `google-ads-audit`. In brief, `getting-started` covers onboarding and guidance on the plugin's workflow, `google-ads` handles work with Google Ads through Markifact, and `google-ads-audit` runs a full Google Ads audit through Markifact. All four pieces are listed as included with Google Ads by Markifact, which is Markifact's plugin in the Claude marketplace.